**`/copy` works while Claude Code sandboxing is on**

The `/copy` command writes to the clipboard from the Claude Code process itself, not from a sandboxed command, so sandboxing does not block it. That makes it the way to get Claude's output onto your clipboard when tools such as `pbcopy` fail inside a sandboxed Bash command. Ask Claude to print the content in its response first, and then run `/copy`.